Once a Rust program has a client for Claude on Amazon Bedrock, generating text is a matter of describing the request, awaiting it and reading the answer:

```rust
let client = bedrock::ClientBuilder::from_env()
    .region("us-west-2")
    .default_header("anthropic-version", "bedrock-2023-05-31")
    .build()?;

let model = "global.anthropic.claude-opus-4-6-v1";
let params = MessageCreateParams::builder()
    .model(model)
    .max_tokens(256)
    .messages([MessageParam::user("Hello, world")])
    .build();
let message = client.messages().create(params).await?;
let answer = message.text();
```

The version header is required for models numbered 4.6 or lower. In the Anthropic Rust SDK, the two request types, `MessageParam` and `MessageCreateParams`, are imported from `anthropic::types::messages`.